"Scheduled tasks: hand Claude the work you repeat every week" is an Anthropic webinar held with its partner Andela. It was scheduled for Dec 22, 2026, 10:00–11:00 AM PT, as a 60-minute live session on having Claude run recurring work on a schedule, with live Q&A to follow. The featured speakers listed were Cory Hymel, Head of Research at Andela, and Ethan Abrams, Customer Success at Anthropic.